**Adding an outside party at launch**

An API dependency with no service level agreement, a vendor onboarded without a data processing agreement, and an integration partner whose data practices differ from the company's are three typical results of adding an outside party to a product. Catching them means confirming a contract is in place, confirming a DPA where data flows, and asking whether that party's uptime or security failure would land on the company. Launches that involve no new external parties skip the exercise. Anthropic's product-legal plugin files it under third-party interactions in the Eight-Category Launch Review Framework.